Water-quality tests at a city aquarium take a while, and the logs show the session announcing twice that it needs action on the same test. The developer suspects the first request was lost and considers running the test again.

Nothing was lost. In a Claude Managed Agents session (beta, header `managed-agents-2026-04-01`) with async tools, which let the agent reply while calls run, the session can go idle with `requires_action` more than once for one open call. It happens because nothing else is running while the client's tool works. For instance, `session.status_idle` can list the call right after `agent.custom_tool_use`, and list it again after the agent answers a keeper's message.

A client that already started the test from the call's own event can ignore all of those idle events. It runs the test once and sends `user.custom_tool_result` when the test completes.